**The keyless Console option reappears after a failed Claude Code sign-in**

An administrator who has set only `forceLoginMethod` to `"console"` may find that developers still reach Claude Code's sign-in without an API key. They do so by retrying after a sign-in fails. Removing the option from the login screen takes a different key, which works from any settings file and covers the sessions that file applies to: `forceLoginOrgUUID`. That key changes what the login screen offers but does not stop Anthropic profiles, so an existing profile, or a new one made through `ant auth login`, remains usable.